Eric Andersen, President and CEO of AIG, is quoted in Anthropic's case study on the insurer. He said of AI and AIG's work with partners like Anthropic that "it has to create value for clients and colleagues." In his words, "Every workflow we build should help our colleagues work faster, smarter and more consistently, while improving the experience and outcomes for our clients." Among the results he named were sharper underwriting, more responsive claims service and faster turnaround times.